The status of Anthropic SDK middleware is stable on seven platforms. Middleware is the SDK hook for running code before a request is sent and after a response is received. The platforms are:

- Claude API
- Claude Platform on AWS
- Amazon Bedrock
- Amazon Bedrock (bedrock-runtime)
- Microsoft Foundry
- Claude Models on Google Cloud (Anthropic managed)
- Claude Models on Google Cloud (Google managed)